**As a contractor I got a client's traffic capture. Replayed on my own account, the thinking blocks drop and I get no explanation. Is their harness that broken?**

That result says nothing about their harness. When a conversation captured under one organization is replayed to the Claude API with a key from a different organization, its `thinking` blocks still get dropped, but the drop isn't diagnosed. You therefore can't tell from this run whether the client's code edits history in a way that fails the preserved-thinking check (the test that the conversation before a replayed block is unchanged). Discard these numbers. Rerun the replay with a key from the organization that produced the capture, for example by having the client run it.